**What do `scope_id` and `betas` mean on `files.list`? A teammate left this Ruby line in our Claude Managed Agents app with no comment.**

```ruby
files = client.beta.files.list(scope_id: "sesn_abc123", betas: ["managed-agents-2026-04-01"])
```

That line asks for the files of a single Managed Agents session. `scope_id:` takes the session's ID, here `"sesn_abc123"`; in real code you would pass `session.id`. `betas:` is an array naming the beta `"managed-agents-2026-04-01"`, and you send it together with `scope_id:` for this lookup. The value returned wraps the entries, so reach into `.data` to get them:

```ruby
files.data.each { |f| puts f.id }
```

Any of those IDs can then be handed to `client.beta.files.download` to fetch the file's content.